**Auto mode reported as unavailable in Claude Code**

When Claude Code reports auto mode as unavailable, start with the requirements for plan, organization, provider, and model, and check whether any settings file sets `disableAutoMode`. Two server-side causes are also possible: Anthropic may have turned auto mode off, or the server may have rejected auto mode for your account. A session that received either of those answers keeps auto mode off until the session ends, so start a new session later.